Someone edits the chart on slide 7 and forgets the narrative on slide 4: that is how a pitch deck goes wrong quietly, in the example Anthropic gives. Catching it means tracing claims back to their evidence, so "declining margins" is compared with the direction of the chart, and "#1 player" is compared with revenue and share figures. This tracing is the data-narrative alignment step of the ib-check-deck skill, found in the Pitch Agent plugin of anthropics/financial-services.